**Signing out of a built-in connector in Claude Desktop on 3P**

Someone who signed in to the bundled GitHub MCP server through GitHub CLI remains signed in to GitHub CLI after leaving the connector, and in that setup GitHub CLI is what holds the token. In other cases, Claude Desktop on third-party (3P) deployments has the user sign in to Microsoft 365 or GitHub from within the app and keeps the tokens encrypted on the device. The control that ends the connector's sign-in, and only the connector's, is **Disconnect** in connector settings.